The initial message of a coding conversation in the Claude apps is where complete context about your coding environment belongs. Providing it upfront is one of Anthropic's best practices for making efficient use of your plan's message allocation, the number of messages you can send, which varies by Claude plan. Background supplied at the start helps Claude understand what you need and reduces the back-and-forth messages that would otherwise go to clarification.